**Naming one specific function in `tool_choice` should be safer than `"required"`, shouldn't it? I'm running OpenAI SDK code against Claude.**

It isn't safer. Both settings force a tool call, and the Claude API's OpenAI SDK compatibility layer treats them the same way: on some models, a `tool_choice` of `"required"` or of a named function returns a 400 error. Switching from one to the other doesn't avoid the problem on those models.

Set `tool_choice` to `"auto"` instead. The restriction varies by model, so a forced tool call that succeeds on one Claude model can fail when you change the model name. If your test harness loops over several Claude models, `"auto"` is the value that avoids this error.